**Google Application Default Credentials with `inference.provider: vertex`**

Google Application Default Credentials authenticate a self-hosted Claude Managed Agents server whose `inference.provider` is `vertex`, the value for Claude Models on Google Cloud (Google managed). The credential is the file that `GOOGLE_APPLICATION_CREDENTIALS` names, or the service account that Compute Engine, Cloud Run, or GKE attaches. That identity needs the `roles/aiplatform.user` role on the project. The project itself needs the `aiplatform.googleapis.com` API enabled, along with the Claude models you use.